**Process steps: score on the meal plan prompt**

Process steps, which tell Claude what to do in sequence, scored 7.3 in the meal plan prompt test in Claude Academy's Claude with Amazon Bedrock course. The steps had Claude calculate calories first, then figure out macros, then plan timing, and so on. That result was a significant improvement on the 3.92 baseline prompt without guidelines. Quality guidelines, which list attributes of the output, reached 7.86 in the same test.